The server, the egress gateway, and workers are three independent origins of outbound traffic in self-hosted Claude Managed Agents. The server keeps to its defined list of destinations. The egress gateway, if you run it, contacts the hosts you list for it and passes them the credential values you store for them. Workers, the programs that run an agent's shell and file tools, reach whatever their container, VM, or other sandbox is allowed to reach.